**Which outside tools does Anthropic's Customer Support plugin connect to out of the box?**

The plugin includes MCP connections, its links to outside tools and data, in six categories:

- Chat: Slack, for internal discussions and customer channel context
- Support platform: Intercom, for ticket history and customer conversations
- CRM: HubSpot, for account details and contact information
- Knowledge base: Guru and Notion, for internal documentation and runbooks
- Project tracker: Atlassian, for bug reports and feature requests
- Email and cloud storage: Microsoft 365, for customer correspondence

Alternative tools in each category are listed in the plugin's CONNECTORS.md file.